**Which Claude connector works with email rather than the calendar?**

Suppose a person asks Claude to find messages in their Google mailbox and analyze what those emails say. That job differs from asking "What meetings do I have tomorrow?" or adding a budget review on Friday. Schedule questions and event changes belong to the Google Calendar connector in the Claude apps. Searching and analyzing email is handled by a different integration, the Gmail connector.